A test case fails on its first try, the eval runner tries it again, and the second try passes. When a Claude-powered app is being improved round by round against that eval, this case counts as a fail, and only a decision by the app's owner changes the outcome. The practice is called scoring strict per attempt, and `/claude-api hillclimb` applies it whenever the runner is found to retry failed cases.